Some of a team's know-how exists only in one person's head, and some has to be explained again whenever a newcomer joins. Capturing both kinds is the job that Anthropic assigns to skills, which package procedural knowledge for Claude to follow. This description of what skills are for appears in "Extending Claude's capabilities with skills and MCP servers," an Anthropic article dated December 19, 2025.